To ask Wolfram Alpha something, Claude needs to provide a single piece of input: the query text. The Claude Cookbook's Python recipe for the Wolfram Alpha LLM API, published April 3, 2024, expresses this with an object schema holding one mandatory string, described as "The query to send to the Wolfram Alpha API." That parameter is called `search_query`, and the schema below is the `input_schema` of the tool named `wolfram_alpha`.

```python
input_schema = {
    "type": "object",
    "properties": {
        "search_query": {
            "type": "string",
            "description": "The query to send to the Wolfram Alpha API.",
        }
    },
    "required": ["search_query"],
}
```